# Code review: a Python compaction call without its beta header

A pull request adds conversation compaction to a support assistant that runs Claude Opus 5.6 on the Claude API and sends thinking blocks back on each turn. The author wants the API to summarize older messages while the thinking in the turns that follow the summary stays valid. Here is the submitted Python SDK call:

```python
summary = client.beta.messages.create(
    model="claude-opus-5-6",
    max_tokens=16000,
    system=SYSTEM,
    thinking={"type": "adaptive"},
    messages=history[:2],
    compaction={"type": "summarize"},
)
```

**Blocking: add the header.** Compaction and preserved thinking requires the `compact-2026-09-04` beta header on Messages API requests, and this call doesn't send it. In Python, the header goes in the `betas` list:

```python
summary = client.beta.messages.create(
    model="claude-opus-5-6",
    max_tokens=16000,
    system=SYSTEM,
    betas=["compact-2026-09-04"],
    thinking={"type": "adaptive"},
    messages=history[:2],
    compaction={"type": "summarize"},
)
```

**Comment: record why the header is there.** A beta header opens access to experimental features and new model capabilities before they join the standard API. A short code comment would tell the next reader that this feature is still in beta, runs through the Messages API, and is offered on select models only.

**Checked: the model qualifies.** On the Claude API, the beta covers nine models: Claude Fable 5.2, Claude Mythos 5.2, Claude Fable 5.1, Claude Mythos 5.1, Claude Opus 5.6, Claude Opus 5.5, Claude Sonnet 5.6, Claude Sonnet 5.5 and Claude Haiku 5.5. Claude Opus 5.6 is among them. If the model name later moves into configuration, validate it against these nine.

**Follow-up for tests.** Setting `thinking.block_binding.prefix_mismatch_behavior` to `"error"` makes a request fail with a 400 when a kept thinking block no longer matches its conversation. That setting needs a second header, `thinking-binding-controls-2026-08-01`, alongside `compact-2026-09-04`.